**I set up `/loop` in a Claude Code cloud session. It's in the cloud, so the timer keeps running no matter what, right?**

Not quite. In a cloud session, a `/loop` timer stops with its container, so once the container stops, the timer does too. Claude Code 2.1.319 (November 6, 2026) added a note about this to `/loop` confirmations in cloud sessions. The confirmation also comes with an offer of a loop that survives. If your loop needs to outlast the session's container, take that offer when Claude Code confirms the `/loop` rather than relying on the timer.